A QA lead is puzzled. The release finished cleanly, but the announcement that should follow it never appeared, even though her team had marked that flow as tested from start to finish.

Anthropic's On-Call Kit has a row for this in its example deploy-rollout triage reference. If a deploy "succeeded" but the downstream notification never fired, and every prior "end-to-end" test injected its payload downstream of the sender, it usually means the sender has never actually been tested. The tests skipped the component that sends the notification.

The reference says to treat the pipeline as unverified from the front door and to test from the true entry point before trusting any component. In the kit's fictional incident INC-142, this gap cost 3 false "verified" claims.